A company preparing to give its own customers zero data retention on Claude can obtain Anthropic's terms while other preparation is still in progress. Specifically, it needn't wait until its organization for customer traffic is ready, or until requests for those customers carry a user profile ID. Both are still required before the offer can be made, as is an admin who is able to accept the terms. The organization, the user profile IDs and the admin together are what a company needs to offer ZDR to end customers.